**Q: `gitOperation.commit.branch` is undefined on some Bash results. Why?**

In the TypeScript Agent SDK's `BashOutput`, the `Bash` tool's result type, that field is optional. Claude Code fills it with the branch named in git's commit summary line and omits it for a commit made on a detached HEAD. The field also requires Agent SDK v0.3.227 or later, so check your SDK version as well.

Guard the read instead of assuming a branch name is there:

```typescript
import type { BashOutput } from "@anthropic-ai/claude-agent-sdk/sdk-tools";

function logCommit(out: BashOutput) {
  const commit = out.gitOperation?.commit;
  if (commit) console.log(commit.sha, commit.kind, commit.branch ?? "(no branch)");
}
```